**Q: If I forward `MONGO_URI` into the MongoDB cookbook's sandbox, the agent can see the raw connection string, right? And can I use the Mongo shell rather than Python?**

Right. In the self-hosted sandbox of the MongoDB Atlas cookbook for Claude Managed Agents, the agent's `bash` tool runs inside the container, so it can read `MONGO_URI`. The README calls that fine when the task is trusted. For least privilege, it recommends replacing the built-in toolset with your own worker tool that exposes a narrow `mongo_query(...)` in place of the raw URI. As for the shell, add `mongosh` to the image from MongoDB's apt repo and call it like this:

```sh
mongosh "$MONGO_URI" --eval '…'
```